Because context editing and compaction are still in beta on the Claude API, a Go program reaches them through `client.Beta.Messages.New` with `anthropic.BetaMessageNewParams`. Each desired edit is one element of a slice of unions, typed `anthropic.BetaContextManagementConfigEditUnionParam` in the Anthropic Go SDK. That slice goes into `Edits` on an `anthropic.BetaContextManagementConfigParam`, which in turn is the value of the request field `ContextManagement`. The matching beta name belongs in `Betas`; for the compaction edit below it is `compact-2026-01-12`.

```go
ContextManagement: anthropic.BetaContextManagementConfigParam{
    Edits: []anthropic.BetaContextManagementConfigEditUnionParam{
        {OfCompact20260112: &anthropic.BetaCompact20260112EditParam{}},
    },
},
```